`gsc-api-freshness-windows` is included in GSC (Search Console) Optimizer - Automations.app, a plugin listed in the Claude marketplace. The skill designs date windows and freshness metadata for three kinds of Google Search Console API results: final, recent and hourly. Its listing names comparing reports, detecting incomplete days and scheduling authorized incremental retrieval as occasions for using it.